After trying his distributor-catalog parser on claude.ai, a comic shop's developer wrote down every Python library it imports and called the dependency work finished. Next week his storefront will use it through the Claude API.

His list covers half of the check. Before an Agent Skill (instructions and scripts packaged for Claude) is shared, its required packages should be both listed in the instructions and verified as available. The second step matters because the code execution environment differs by platform. On claude.ai, a Skill can install packages from npm and PyPI and pull from GitHub repositories. On the Claude API, there is no network access and nothing can be installed at runtime.

He therefore keeps the list in `SKILL.md` and confirms each entry against the Code execution tool documentation before handing the Skill over.